**Q: I've been telling my board that what holds enterprise AI back is that models aren't capable enough and cost too much. Would Anthropic's research back me up?**

It would not. The strategic takeaway that the 2026 State of AI Agents Report draws from Anthropic's 2025 Economic Index is that the biggest barriers to enterprise AI value aren't model capabilities or costs. The report points instead to organizational readiness, especially around data accessibility and context aggregation, meaning how well a company can surface and gather the information an AI system needs. It argues that companies that invest in making their internal knowledge accessible to AI systems will be better positioned to capture value from increasingly capable models.